# Streamline Icons: A Briefing on the Claude Marketplace Plugin

Streamline Icons is a plugin with a listing in the Claude marketplace on claude.com, at https://claude.com/marketplace/plugins/streamline-icons. The listing credits Streamline as the maker and carries the label "Anthropic verified". Its one-sentence description reads: "Insert PNG and SVG icons, illustrations, elements and emojis from Streamline, plus open-source sets like Lucide, Heroicons, Phosphor and Font Awesome."

That sentence covers three things: what the plugin inserts, in which file formats, and where the material comes from.

**Kinds of asset.** An asset here means a piece of graphic material that the plugin inserts. Four kinds are named: icons, illustrations, elements and emojis. The plugin's name mentions only icons, so the description is broader than the name.

**File formats.** Two image file formats are named, PNG and SVG.

**Origins.** The first origin is Streamline, the same party that made the plugin. The second is a group of open-source sets, of which four are named: Lucide, Heroicons, Phosphor and Font Awesome. Because the description introduces them with the word "like", these four are given as examples of the open-source sets.

The two organization names on the listing play different roles. Streamline made the plugin and supplies its own assets through it, while Anthropic's name appears in the "Anthropic verified" label.